DLA DIBBS is the Defense Logistics Agency bid board. The opportunity-sources reference of the grant-rfp-writer skill, in Anthropic's Small Business plugin, characterizes it as high volume, with short turnarounds and largely commodity items. It calls DIBBS the feed behind a workflow of 50 bids a week in under two hours a day, and adds that this only works because the filter is brutal and the qualification is fast.